An auction site calls the Claude API in two places. Bidders ask questions about lots while an auction is running, and a cleanup job rewrites seller descriptions for lots that open next week. The developer heard that deferred requests cost half and wrote "50% off the whole bill" in his notes.

Batch processing on the Claude API has a narrower ceiling: 50% of the spend on standard-tier traffic whose results no one is waiting for. The bidders are waiting, and batching adds latency, so their questions contribute nothing. Suppose the description rewrites are standard-tier and make up 30% of the bill. The most batching can save is then half of that share, 15% of the bill. The discount was current as of writing, so he should confirm it on the Pricing page and check that his platform supports batch processing.